**The `default_` prefix and the reply mode pair**

`default_model` and `default_environment_id` are the names that `ccr_agent_updated` puts in `updated_fields` when the Claude Tag settings `model` and `environment_id` change on a Slack channel or workspace. Each is the setting's name with `default_` in front. `reply_mode` follows no such rule: every change to it lists both `self_sleep` and `wake_level`. These names belong to the Activity Feed. The Claude Tag API is in beta and offered only to Claude Enterprise organizations.